**Q: Our TRES export turned up far more unidentified addresses than we can name in one sitting. How do we decide which to tackle first?**

Use the "Address details" tab. In the workbook from the `tres-export-3rd-party-contacts` skill (TRES Finance plugin for Claude Code), that tab is a reference for prioritizing which addresses to label. The highest-volume counterparties are at the top, and each row shows inflow and outflow transaction counts with USD volumes. The Network column, inferred from each address's format, helps narrow down which chain an address belongs to. Names and tags themselves go on the other tab, "Contacts", which lists the addresses in the same order.